**An alert that fires after every advisor consultation**

A team gives its Claude Managed Agents (beta) agent an advisor, a model that the primary thread consults mid-turn, and its failure alert starts going off on healthy sessions. The alert counts ended threads as crashes. An advisor consultation thread terminates when its consultation ends, and an archived thread terminates as well. Those cases and an unrecoverable error all surface as `session.thread_status_terminated`, so that event cannot serve as a failure signal without further context.